A general counsel at a mid-sized lender has three lawyers who each skim agency announcements on their own. Nobody is sure which new rules affect the company's written policies, and the team's weekly meeting starts with everyone comparing notes. She wants one tool that follows the news and hands the team a single summary.

Regulatory Legal, a plugin listed in the Claude marketplace on claude.com, is built for this job. It watches regulatory feeds and diffs new rules against the team's policy library, which means it compares each new rule with the policies the team already has. It also tracks comment deadlines and open gaps. Its output is a digest written for the team to read on Monday morning. To get it, she opens the Regulatory Legal listing in the marketplace and selects "Add to Claude."